Members of a coworking space reserve desks through a chat agent. Its history jumps from the member's request straight to the desk system's answer, because the developer never saved the reply in which the model asked for the lookup.

An agentic loop on the Claude API records two messages per pass, in order. First comes the model's entire previous reply, which contains the `tool_use` block (the tool call) and any text. Then comes a user message whose `content` is a list of `tool_result` blocks carrying the output. In Python, with `response` from `claude-opus-5-6`:

```python
messages.append({"role": "assistant", "content": response.content})
messages.append({
    "role": "user",
    "content": [
        {
            "type": "tool_result",
            "tool_use_id": tool_use.id,
            "content": json.dumps(result),
        }
    ],
})
```

`response.content` is appended whole. Including it gives the next request the full history, with the call whose `id` the `tool_use_id` refers to.